**Worked example: four connections through the Anthropic Sandbox Runtime filter**

Suppose a program using the Anthropic Sandbox Runtime library has `api.github.com` in `network.allowedDomains`, has `example.com` in `network.deniedDomains`, and gives one invocation an extra allow list that lasts as long as it runs:

```typescript
const commandId = randomBytes(16).toString('base64url')
// commandId was also passed to wrapWithSandbox as { commandId }
SandboxManager.registerCommandNetworkLists(commandId, {
  allowedDomains: ['registry.example.org', '*.cdn.example.org:443'],
})
```

The id holds 128 bits of randomness in 22 characters. A shorter id makes the call throw, as does an invalid entry; entries follow the grammar, matcher and validation of `network.allowedDomains`.

Connections are evaluated in five steps: (1) a `network.deniedDomains` match denies, (2) a `network.allowedDomains` match allows, (3) `network.strictAllowlist` denies, (4) a match in the list registered for the presented id allows, and (5) the ask callback decides, or the connection is denied if there is none.

- `example.com` is denied at step 1.
- `api.github.com` is allowed at step 2.
- `registry.example.org`, presenting the registered id, is allowed at step 4. With `network.strictAllowlist` in force it would be denied at step 3.
- An unlisted host reaches step 5.

At that last step, the `SandboxAskCallback` given as the optional second argument of `SandboxManager.initialize` receives `{ host, port }`. It sees only destinations that no list decided and is never called under `network.strictAllowlist`. If it resolves to `{ allow: false, reason: '...' }` on a release where `SandboxManager.askCallbackDenyReason` is `true`, the connection is refused and the reason appears in the violation line. A reader of the `<sandbox_violations>` block, a model included, learns why and what to do instead, and the sandboxed client receives the reason as the status phrase of the `403` answering its CONNECT.